**Could an organization-level setting keep my team out of the Claude Managed Agents beta, even with working credentials?**

Yes, one can. To use cloud or self-hosted sandboxes, your organization must not have HIPAA readiness enabled. Beyond that, you don't apply to join the beta for either sandbox type. The full list of prerequisites:

1. Credentials for the Claude API, or for a cloud platform that offers Managed Agents.
2. A beta header on each request to a Managed Agents endpoint (`anthropic-beta: managed-agents-2026-04-01` in raw HTTP, unless the feature's own documentation page says otherwise).
3. For cloud or self-hosted sandboxes, an organization without HIPAA readiness enabled.